**What the Microsoft 365 connector leaves in place and what enters the chat**

Claude's Microsoft 365 connector leaves the original email and files of a personal Microsoft account in that account. The content that Claude retrieves, however, becomes part of the person's chat, and tool call results (what the connector's tools return to Claude) are retained in stored chats. This handling applies to personal accounts such as Outlook.com, Hotmail, Live, or MSN on Free, Pro, Max, and Ultra plans.